**SPIRE, Okta and Kubernetes issuers that you operate**

A SPIRE OIDC discovery provider, an Okta custom authorization server with a configured rotation schedule, and a self-managed Kubernetes cluster are examples of issuers that a team runs itself for Workload Identity Federation on Claude Platform. For these, confirm that the rotation policy places each new signing key in the JWKS (the issuer's public key set) ahead of its first use. The recommended lead time is at least 15 minutes. Managed identity providers typically handle this early publication without any action from you.